The manager of a small tribal government office wants to try Claude with a handful of staff. He can't predict how much they will use it, and he doesn't want to promise a large sum before anyone has tried it.

Anthropic's agreement with the General Services Administration (GSA), announced October 27, 2026, addresses that concern. Agencies aren't bound by a minimum spend commitment under the agreement, and they can pay for the usage they consume. Anthropic said this lets agencies start without a large upfront commitment. The terms come with a 40% discount on Claude Enterprise, Claude for Government, and the Claude API, and that discount extends to tribal governments along with state, local, and territorial ones. His office can begin with a few users and pay for what they actually use.